Atlassian Confluence is a place where enterprises often store official brand documentation, according to the search strategies of Tribe AI's Brand Voice plugin. The plugin's discover-brand skill searches it at three levels. At the space level it looks for spaces named "Marketing", "Brand", "Communications" or "Sales Enablement", or labeled "brand", "style-guide" or "guidelines". At the page level it uses queries such as "voice and tone guidelines", "content standards" and "editorial guidelines". Template search uses "email template", "proposal template" and "presentation template".